A skill name collision in Claude Managed Agents (beta) doesn't hide either skill. The collision arises when a skill discovered in a mounted GitHub repository has the same name as one attached through the agent's `skills` array (`Skills` in C# and Go), or as one from another repository mounted on the session. In both cases the two skills are available, and the agent receives each of them with its own path.